**Q: Why does Claude stop and ask me to confirm before it builds any CAD variants? It's connected to my CAD system already.**

The live connection is the reason for the pause. The design-space-explore skill in Anthropic's Claude for Manufacturing plugin, which generates variants of a CAD model across parameter ranges, tells Claude to confirm the plan with the engineer before generating anything. In the skill's words, "A live CAD connection makes 3,000 low-value variants exactly as easily as 30 good ones." A file export has a natural ceiling, but a live connection has none. With nothing else to cap the size of the run, asking you first is the only check the skill has.